**Q: How does the Claude Cookbook RAG guide decide whether an answer is right? What does the grader's output look like?**

The end-to-end evaluation in Anthropic's Claude Cookbook guide on retrieval augmented generation (RAG), published July 2, 2024, uses a model as the judge. In the recorded run, Claude 3 Haiku generated the answers and Claude 3.5 Sonnet judged them. The judge compares a Generated Answer, which is the pipeline's output, with a Correct Answer, which is the reference. It replies with a `<content>` block that holds an `<explanation>` and an `<is_correct>` tag set to true or false:

```xml
<content>
<explanation>The Generated Answer is correct. ...</explanation>
<is_correct>true</is_correct>
</content>
```

The explanation gives the judge's reasoning, and `<is_correct>` carries the verdict.